**Are Claude message threads out of beta on any platform yet?**

Not on any of them. Four platforms offer message threads, the Messages API feature that keeps a conversation on the server briefly so that later turns send only new messages, and the status is beta on each one:

- Claude API
- Claude Platform on AWS
- Claude Models on Google Cloud (Anthropic managed)
- Microsoft Foundry

The beta header is `message-threads-2026-08-12`, and it belongs on every request of a thread, continue requests as well as the create request. The SDK thread helper adds it for you. If you set the `thread` field yourself, send the header yourself too.